**Q: Claude Desktop says `Your organization's launcher isn't set up on <host>` when a user starts an SSH session. Is this purely a launcher problem, or is something else behind it?**

A refused credential is behind it. Claude Code on the SSH host needs an inference credential that works there, and Claude Desktop normally reports a refused credential kind with the card "SSH sessions can't use your model provider settings".

The title changes to `Your organization's launcher isn't set up on <host>` when both of these hold:

* The `claudeCodeProcessWrapperEnabled` setting is on.
* The host runs Linux or macOS and names no launcher, the program that would start Claude Code there.

This card therefore tells you that the credential kind was refused and that the host names no launcher.